Syncing a company's groups and group members into a claude.ai organization is possible in code, since Claude Enterprise offers both reads and writes for them. The same organization can read custom roles, work with spend limits, call the Claude Enterprise Analytics API, manage members and invites, and query usage and cost analytics. The primary owner first creates a key in claude.ai with the matching scopes (custom-role reads use `read:members`). In current SDK releases, the accessor to look under is `client.beta.organization`.